**Q: How do I get Claude Code to run my check script after every file edit? And what's the empty `args` I've seen in examples?**

Register a `PostToolUse` hook in `.claude/settings.json` with the matcher `Edit|Write`:

```json
{
  "hooks": {
    "PostToolUse": [
      {
        "matcher": "Edit|Write",
        "hooks": [
          { "type": "command",
            "command": "${CLAUDE_PROJECT_DIR}/.claude/hooks/api-policy.sh",
            "args": [] }
        ]
      }
    ]
  }
}
```

The empty `args` list makes Claude Code run the script directly instead of through a shell. Save your script at the path given in `command` and make it executable with `chmod +x`. Two limits apply. A hook that runs after an edit cannot undo it, although exit code 2 puts the script's message in front of Claude so it can fix the line. This matcher also does not fire when a shell command rewrites the file.